**Why hasn't my outcome evaluation started? The agent looks finished to me.**

Check whether a script is still open. In a Claude Managed Agents session created with async tools, the setting that lets the agent keep working and replying while its calls run, an outcome evaluation is held back until one of two things happens: no script remains open, or a stop ends the turn.

A reply from the agent therefore doesn't mean evaluation is about to begin, since the agent can answer before its open calls end. If a script has a call that waits on you, such as an approval or a custom tool result, look for that call in the event history and answer it.